**Our Kubernetes cluster is a few releases behind on self-hosted Claude Managed Agents. Anything extra to watch for with session files when I pause an agent?**

Yes. If you don't run the latest release, check whether the `dispatcher.retentionDays` setting can delete files during a pause. That setting is the number of days that the dispatcher counts for session file retention on Kubernetes. Until you've confirmed how your release behaves, don't treat the pause as a guarantee that `/workspace` files will still be there later.

You can keep your own copy in the meantime. Copy from the running pod, or mount the session's volume, named `workspace-<sandbox-name>`, read-only. Use a tool that doesn't follow symbolic links, such as `tar`, and verify the result with `tar -tf`.